**Claude Fable 5 and Claude Mythos 5: what the two models share**

On June 9, 2026, Anthropic launched two models together. Claude Fable 5 (`claude-fable-5`) arrived as its most capable model open to all customers. Claude Mythos 5 (`claude-mythos-5`) was released for participants in Project Glasswing. The two have the same headline limits: a context window of 1M tokens by default and a maximum output of 128k tokens.

Both models have adaptive thinking always on, and it is the only thinking mode that they offer. That has three consequences for a Messages API request. The setting `thinking: {"type": "disabled"}` is not supported. A manual extended thinking budget, meaning a fixed token allowance for reasoning, returns a 400 error. Assistant prefill, in which the caller supplies the opening of Claude's reply, also returns a 400 error.

Token counts need a fresh look as well. Claude Fable 5 and Claude Mythos 5 use the tokenizer that was introduced with Claude Opus 4.7. A tokenizer splits text into the tokens that a model reads and writes, and this one yields roughly 30% more tokens for the same text than models before Claude Opus 4.7 did. The figure is approximate, because the exact increase depends on the content and the shape of the workload. To get a real number, send your prompts to the token counting API with `model: "claude-fable-5"`.

One further condition applies to Claude Fable 5: it requires 30-day data retention. The model is not available under zero data retention.